**Q: I changed concurrency handling in the healthcare contracts engine and one test run passed. My gut says a single run proves nothing here. Correct?**

Correct. The contracts `verify` skill in anthropics/healthcare says concurrency changes need racing, not single runs. Spawn at least 16 instances of the documents MCP server in the background with `&`, test against both a fresh and a warm database, and run at least 60 trials for each.

Do the spawning under `/bin/bash`. The skill warns that zsh backgrounding under the CC sandbox emits bogus `nice(5)` failures. For reproduction evidence on the Desktop side, search the log for `LocalMcpServerManager`:

```
grep LocalMcpServerManager ~/Library/Logs/Claude/main.log
```